**Before I run anything: which images does the MCP tunnel stack pull, and can those containers write to my config or certs?**

The Docker Compose reference for MCP tunnels on Claude Platform (research preview) pulls `cloudflare/cloudflared` and `us-docker.pkg.dev/anthropic-public-registry/images/mcp-proxy`, each pinned by SHA-256 digest. Both run with the same hardening:

```yaml
user: "65532:65532"
read_only: true
security_opt:
  - no-new-privileges:true
cap_drop:
  - ALL
```

The `mcp-proxy` service can't write to either path, since its two mounts are read-only:

```yaml
volumes:
  - ./config/mcp-proxy.yaml:/etc/mcp-gateway/config.yaml:ro
  - ./data:/data:ro
```

The `cloudflared` service has no mounts and receives `TUNNEL_TOKEN` through its environment. With programmatic access, the separate `setup` service does mount `./data:/data` with write access.